Human creatives have memory and always try to do something new, and that observation leads to a practical suggestion for Claude: keep quick notes on the design ideas it has already tried, because they can help in future passes. The suggestion applies only if Claude has a space to write such notes. It is made by the frontend-design skill in the Frontend Design plugin, which lives in Anthropic's claude-plugins-official repository.